Sales rep Jae-won wants his outgoing calls to be able to show certain numbers, and the engineer building the team's Zoom Phone tool needs to add, remove and list those numbers for him individually, not for a whole office.

These are a user's customized outbound caller ID phone numbers. The Zoom plugin in Anthropic's knowledge-work-plugins repository gives their granular OAuth scopes, the permission strings tied to Zoom API endpoints, in `skills/oauth/references/granular-scopes.md`. Adding numbers uses `phone:write:user_customized_number`, removing them uses `phone:delete:user_customized_number`, and listing them uses `phone:read:list_user_customized_number`.

Each is available unsuffixed or with `:admin` or `:master`, whereas the matching `site_customized_number` scopes for sites list only the two suffixed forms. The unsuffixed set for Jae-won's case is:

```
phone:write:user_customized_number
phone:delete:user_customized_number
phone:read:list_user_customized_number
```